Before a scientist pastes a file into Claude or any other AI tool, three things are worth checking: who the data belongs to, whether a person could be identified from it, and whether the agreement with that tool covers it. This check is the key takeaway of the lesson "Decide what data you can share with AI" in the Claude Academy beta course AI Fluency for Scientists.